The owner of a bicycle repair workshop spends his mornings in long WhatsApp exchanges, asking each customer the same things: what kind of bike, what is wrong with it, and which day suits. He would rather collect those answers in a fixed order and end with a booked slot.

WhatsApp Business Skills, a plugin that Automations.app lists in the Claude marketplace, contains a skill aimed at this, named `whatsapp-flows-design`. According to the listing, it designs WhatsApp Flows for three purposes: appointments, lead qualification and structured customer intake. The workshop needs two of them, since booking a day is an appointment and the questions about the bike are structured intake. Lead qualification, the third, would suit a business sorting promising inquiries from casual ones. The owner gets the skill by choosing "Add to Claude" on the plugin's marketplace page.